The `bedrock-invoke` format, like `vertex-raw-predict`, has streaming off by default under the `gateway` provider in self-hosted Claude Managed Agents. As long as nobody has turned the provider's `streaming` setting on, replies in either format aren't streamed. If only long replies fail on such a server, apply the non-streaming fix: raise the read timeouts of the model gateway and of its proxies until they match `limits.model_call_timeout`, which is 20 minutes unless changed.